**Is `model_id_overrides` in self-hosted Claude Managed Agents a Foundry-only thing, or do the other clouds have it?**

All three cloud providers accept it. The optional `inference.model_id_overrides` setting maps a Claude API model ID, on the left, to the name that your cloud account uses, on the right:

| Provider | Example entry |
| --- | --- |
| Amazon Bedrock (`bedrock`) | `claude-opus-5-6: us.anthropic.claude-opus-5-6` |
| Claude Models on Google Cloud (Google managed) (`vertex`) | `claude-haiku-4-5: claude-haiku-4-5@20251001` |
| Microsoft Foundry (`foundry`) | `claude-opus-5-6: team-a-opus` |

Add an entry when your account has a model under a different ID from the one that the server sends. Both sides must name the same model, because the server builds each request for the model that the agent names.